N. California (`us-west-1`), Paris (`eu-west-3`), and Melbourne (`ap-southeast-4`) serve Claude's Messages API on Amazon Bedrock, yet they are missing from the shorter region list for Anthropic's agent offering there. That list has 14 entries: `ap-northeast-1`, `ap-northeast-2`, `ap-south-1`, `ap-southeast-1`, `ap-southeast-2`, `ca-central-1`, `eu-central-1`, `eu-north-1`, `eu-west-1`, `eu-west-2`, `sa-east-1`, `us-east-1`, `us-east-2`, and `us-west-2`. These are the AWS regions where Claude Managed Agents is available.